A public library system is giving Claude's catalog lookup a second machine. The developer has written the environment file and is staring at the original server's folder, unsure whether to archive all of it or only parts.

An added Docker Compose host for a Claude Enterprise MCP tunnel takes four things from the first host, the machine set up first:

- `docker-compose.yaml`
- `config/`
- `data/tls.crt`
- `data/tls.key`

The two TLS files are the server certificate and its key, which an added host shares with the first host. Once they're in place, she gives both of them owner `65532` and mode `0600`. Any copy made during the transfer, such as an archive left in a home directory, gets deleted. The connect token isn't on this list: the new host gets its own, named for it, from an Owner or Primary Owner.